`could not read context source` in a Claude Code self-hosted runner's log means the git host kept answering HTTP `429`, or a wrapper you installed as `git` kept exiting `75`, and the runner skipped that repository. It differs from `could not access context source`, which reports a refused access check. To retry, start a new session. The runner also tries the repository again each time the same session starts on a runner. Self-hosted environments are in public beta on Team and Enterprise plans.